A developer on a small infrastructure team has been asked to write the code that keeps an agent cycling through its steps. She would rather not own that code, but she does want the team's tools to remain in its own AWS account.

KnowBe4, an early access customer, described that division in Anthropic's announcement of the public preview: "With Claude Managed Agents for Amazon Bedrock, Amazon Bedrock operates the agent loop and our agents' tools stay in our own AWS account, all of it with the IAM, VPC, and audit controls we already use."

The company added that in early testing it saw measurable improvements to its software factory without building the orchestration itself. It framed its standard this way: "Security is what KnowBe4 sells, so our agents have to meet the same bar." The improvements are KnowBe4's own report and come from early testing.